**How an organization blocks a model in Claude Code**

Organizations can keep a model out of Claude Code sessions in several ways. An admin can disable it in the claude.ai admin console. Managed settings can leave it off an `availableModels` allowlist, or place it on a `deniedModels` list. A session configured for such a model runs on a substitute, provided a permitted model remains, and Claude Code says which one. For a session that asked for `claude-opus-4-8`, the notice can read `Model "claude-opus-4-8" is restricted by your organization's settings. Using claude-sonnet-4-6 instead.`